Writing a tutorial, documenting an API, describing the architecture, or updating content that has gone stale all count toward advancement in the Model Context Protocol (MCP) project. User guides qualify as well. The project groups these contributions under "Documentation", one of the contribution pathways recognized alongside code contributions and specification work. The rule comes from SEP-2148, the MCP Contributor Ladder proposal created on 2026-01-15, whose Final text reflects the accepted design without later changes.